**Q: I switch between several AWS accounts during the day. What keeps the Anthropic Terraform provider from running against the wrong one?**

The required `aws_account_id` argument does. With `platform = "aws"` (Claude Platform on AWS) or `platform = "bedrock"` (Claude Managed Agents on Amazon Bedrock), the provider stops unless the AWS credentials it uses belong to the account you named. For example, a block with `aws_account_id = "123456789012"` won't continue with credentials from any other account, whether they came from the default AWS credential provider chain or from the profile in `aws_profile`.

On Claude Platform on AWS, being in the right account is only one of two conditions. The credentials must also hold the permissions set out in that platform's documented IAM policies, so check those as well as the account number.